The `priority` parameter of `forward_bugs_to_engineering`, an example one-click action template in the TypeScript email-agent demo (anthropics/claude-agent-sdk-demos), carries the bug's priority level. It is a string, and a JSON schema `enum` limits it to four exact values running from "P0 - Critical" down to "P3 - Low". Each value includes both the code and the word.

```typescript
priority: {
  type: "string",
  description: "Bug priority level",
  enum: ["P0 - Critical", "P1 - High", "P2 - Medium", "P3 - Low"]
}
```